**Questions about Slack workspaces in the Claude Tag Terraform resources**

Anthropic's Terraform provider can manage Claude Tag, which sets Claude's behavior in Slack. It works through the Claude Tag API, which is in beta and open only to Claude Enterprise organizations.

*Which workspaces can `anthropic_beta_claude_tag_slack_workspace` manage?*
It manages the settings of a workspace that has been set up beforehand, for instance one that an organization owner connected.

*How do I bring a workspace under Terraform without losing what it stores?*
Write each setting that you want to retain, or import the workspace. Importing follows the channel procedure: an `import` block, a `terraform plan` with `-generate-config-out` that writes the resource block, a review of the generated settings, and `terraform apply`. Use an `anthropic_beta_claude_tag_slack_workspace` address, and get the `slws_` ID from List Slack Workspaces.

*What goes wrong if I skip both options?*
On the workspace's first apply, stored settings that `settings` omits are cleared for good, and Claude may end up turned on or off as a result. The same risk exists for a channel that is already set up.

*Is there a default monthly spending cap?*
Claude Tag has none of its own until a person saves one in claude.ai. Look at the Claude Tag spend limit before enabling Claude in a workspace that was recently connected.

*Does destroying the resource remove the workspace?*
No. The workspace survives, and so do its settings.

*Which key scopes are involved?*
The Enterprise Admin API key in `ANTHROPIC_API_KEY` needs `read:claude_tag`, and applying changes additionally requires `write:claude_tag`.